The Claude Admin API call `POST /v1/organizations/users/{user_id}/sign_out`, in beta for Claude Enterprise, ends a member's sign-in sessions and trusted devices on every browser and device. It also ends that member's OAuth tokens for the organization. Three things fall outside its reach: API keys, cloud sessions that are already running, and scheduled routines. Anthropic's changelog advises checking those separately.